`get_bills` is the second Xero read in year-end mode of the tax-season-organizer skill in Anthropic's small-business plugin. Claude is told to call it with `include_line_items=true` and status `PAID`, and to group the results by `contact.name`. It is used when Xero's 1099 summary from `get_1099_report_summary` is unavailable, or to cross-check that summary. Bills coded to goods, refunds and transfers are excluded from the totals.